**Telling interim JSON from a final answer**

An application on the Claude Messages API might receive a JSON response while a four-minute test run is still going. Async tools permit a turn to end before a running call delivers its result, so accepting that JSON as complete could be premature. The API doesn't report which calls are running. Look at the calls your application is tracking, or add a schema field that states whether the work is done. Either approach addresses this caveat of using structured outputs together with async tools.